**How do I turn `estimated_tokens` into one number, and why is it sometimes null?**

*Got 150, then null, then 90. Python, raw events from the Claude API.*

Add them up and skip the nulls, which gives about 240 so far. The field is in beta and appears on `thinking_delta` events when you send the `thinking-token-count-2026-05-13` header. Each value covers only the approximate reasoning tokens since the previous estimate, so it's an increment and not a cumulative figure. A `null` means that the event has no estimate.

```python
total = 0
for event in events:  # parsed JSON data of each stream event
    if event["type"] != "content_block_delta":
        continue
    delta = event["delta"]
    if delta["type"] == "thinking_delta":
        total += delta.get("estimated_tokens") or 0
```

JSON `null` parses to `None`, which `or 0` treats as nothing to add.